**For Claude Managed Agents, if I give my research agent a new rule mid-session, do I have to repeat it each turn so it sticks?**

No, once is enough. In Managed Agents you add a system instruction during a session by sending a `system.message` event. It applies to the turn in which you send it and to all later turns.

The event is the route to use because the agent's own `system` field cannot change while a session is running. Suppose that you decide, several turns in, that the agent should cite a link for each claim. Send that rule as a `system.message` event, and it covers the current turn and the remainder of the session.

The Messages API handles this differently: there you append a message with `role` `"system"` to `messages`.